A corporate development manager is drafting a page on a past acquisition in her industry. Her draft says "they bought the company", calls it a "big deal" and says the two businesses were a "good fit". She wants it to read like investment banking (IB) material.

All three phrases are listed as casual in the IB Terminology Reference of the ib-check-deck skill, part of the pitch-agent plugin in Anthropic's anthropics/financial-services repository on GitHub. The reference rewrites "they bought the company" as "the company was acquired". It swaps "big deal" for "transformative transaction". For "good fit" it gives a choice of "strategic fit" or "compelling strategic rationale". Her revised page would say that the company was acquired in a transformative transaction with a compelling strategic rationale.